**Q: Access controls, logging, audits: what does Coefficient SuperAgent claim?**

The Claude marketplace listing for Coefficient SuperAgent, a data agent that answers questions about company business data, makes three claims on these points. On access, it says SuperAgent enforces source-level access for every user. On logging, it says SuperAgent keeps an audit log that covers every question and every answer. On audits, it states "SOC 2 Type II." These claims appear under the listing's "Enterprise ready" heading, together with the statement that SuperAgent connects only to the systems an admin approves.